A developer building a desktop tutoring app has remote video frames reaching her C# code, but they arrive on a background thread rather than the thread that owns her window. She wants to know which layer should hand them over.

The UI Integration Guide for Zoom Video SDK Windows, part of the partner-built Zoom plugin in Anthropic's knowledge-work-plugins GitHub repository, answers with Pattern 7, thread marshaling. In a C++/CLI wrapper (the layer between native C++ and .NET), the native handler converts the YUV frame to a managed Bitmap while still on the native thread and fires an event:

```cpp
void NativeEventHandler::onVideoFrame(YUVData* frame) {
    ManagedWrapper^ wrapper = m_managed;
    if (wrapper) {
        Bitmap^ bitmap = wrapper->ConvertYUVToBitmap(frame);
        wrapper->FireVideoFrameEvent(bitmap);
    }
}
```

The wrapper does not switch threads. Her C# consumer must marshal the event to the UI thread itself before it touches a control.